**Code review: returning a tool result to Claude**

A Python program using the Anthropic SDK had sent a Messages API request to `claude-opus-5-6` with a `tools` array and received `response` with `stop_reason` equal to `"tool_use"`, meaning Claude had requested a tool. The submitted continuation read:

```python
tool_use = response.content[0]
result = {"event_id": "evt_123", "status": "created"}
messages = [{"role": "user", "content": [
    {"type": "tool_result", "tool_use_id": "evt_123", "content": result}
]}]
```

**Finding the block.** Index 0 is an assumption. Text blocks may precede the `tool_use` block, which is the part of the response carrying the tool's name, ID and input. Search by `type`.

**Matching the ID.** `evt_123` identifies the calendar event. The `tool_use_id` field must equal the `id` that came in the `tool_use` block.

**Serializing.** Pass the dict through `json.dumps` so that `content` holds a JSON string.

**Keeping history.** The list drops the earlier turns. Claude should get the whole exchange: the user's original message, its own previous reply under the `assistant` role, and then the result.

The reviewer approved one choice unchanged: the `tool_result` block does belong in a `user` message. The revision, where `user_request` is the original text, `client` the SDK client and `tools` the same definitions as before:

```python
import json

tool_use = next(block for block in response.content if block.type == "tool_use")
result = {"event_id": "evt_123", "status": "created"}

followup = client.messages.create(
    model="claude-opus-5-6",
    max_tokens=1024,
    tools=tools,
    tool_choice={"type": "auto", "disable_parallel_tool_use": True},
    messages=[
        {"role": "user", "content": user_request},
        {"role": "assistant", "content": response.content},
        {"role": "user", "content": [
            {"type": "tool_result", "tool_use_id": tool_use.id,
             "content": json.dumps(result)}
        ]},
    ],
)
```

The follow-up repeats the first request's `tools` and `tool_choice`.